**`BetaBrowserFileUploadInput`**

`BetaBrowserFileUploadInput` is the input of the `file_upload` tool in the browser toolset of the Claude platform's beta Messages API. It sets the value of a file-input element to one or more files.

```
target: BetaBrowserRefTarget
document_ids: optional array of string or null
paths: optional array of string or null
tab_id: optional string or null
```

The `target` must be an element reference. At least one of `paths` or `document_ids` is required, and `tab_id` defaults to the active tab when omitted.